Finding where a contract departs from standard terms, and knowing which issues to handle first, is the job assigned to one capability of a Claude-powered legal work platform. The Claude Marketplace listing reads: "Identify deviations from standard terms and get a prioritized list of issues to address." That line describes the contract review capability of Legora.